Claude Models on Google Cloud (Anthropic managed) supports Enterprise Frontier Safeguards (EFS), which is in beta. There, EFS requires customer-owned storage, meaning a bucket in the customer's own cloud account, for Sealed Safety Data (prompts, responses, and model reasoning encrypted in Anthropic's format). The same requirement extends to Transcripts, the readable copies of a prompt and response, and to Safety Cases.